Getting the right model for each task is one of the capabilities in Glean's Claude Marketplace listing. Two criteria, performance and cost, determine how tasks are matched to models, and teams can also see how AI is being used. The matching and the usage visibility come from Glean Intelligence, while access to Claude models comes through Glean Model Hub.